In the summary indexed documents technique, an advanced type of retrieval-augmented generation (RAG), Claude does two jobs in sequence. First, Claude writes a concise summary for each document in the corpus, meaning the full collection being searched. Second, Claude ranks how relevant each of those summaries is to the query being asked. The ranking step works on the summaries rather than on the full text of the documents.